**Clearing a leftover gateway sign-in**

Marek, a data engineer, follows his company's instructions to sign in with his work organization. The terminal answers with a line he didn't expect: `Claude Code still uses the gateway at`. Signing in appeared to work, but his company's rules aren't in effect.

Claude Code prints this on a computer with no managed settings when the developer is still signed in to a Claude apps gateway. Sessions stay on that gateway, so the organization's Enterprise Admin Console settings don't apply.

The fix has an order. Marek first checks his own Claude Code settings. If they set `forceLoginMethod` to `gateway`, he removes that key and `forceLoginGatewayUrl` too. Then he runs this in his terminal:

```
claude auth logout
```

After that, he signs in to his organization again. If `forceLoginMethod` wasn't set to `gateway`, logging out and signing in again is the whole fix.